**Q: Created a spend tag in Claude Enterprise, but nobody can put it on their standalone chats. Bug?**

That's the default behavior. Tagging chats and sessions is off for a tag until an Owner allows it. To turn it on, the Owner opens the tag's Tag settings and changes Chats and sessions to one of two options:

- **"Optional"** allows users to add the tag to chats and sessions.
- **"Required"** makes users set a value on new chats and sessions. The tag must be set to "Predefined values only," meaning users choose from the Owner's list instead of entering their own values.